On a Tuesday afternoon, Dmitri finishes writing instructions for a weekly dependency check in Claude Code Desktop. It is set for Monday morning, and he doesn't want to wait six days to learn whether his prompt works. He considers moving the schedule to a few minutes from now and changing it back later.

There is a direct way. Every local scheduled task in Claude Code Desktop has a **Run now** action on its detail page, which starts the task immediately without waiting for the next scheduled time. Dmitri goes to the **Code** tab, clicks **Scheduled** in the sidebar (**Routines** in apps that show the earlier name), clicks his task, and clicks **Run now**.

One exception applies: if the task's model requires usage credits on his plan, Desktop can skip runs, including **Run now**, until he switches the model or chooses to continue with usage credits.